The director of a genealogy-research service reads that a faster option was "over the limit" and objects that she never set one. She is right: her developer ran the speed study on the service's Claude API summaries without a named ceiling on cost per task, so the default applied.

A measured latency search, which compares many changes on an eval, has a wording rule for this row of the options table. A lever marked "not tried" with the reason "above your cost limit" shows its price. Where the limit is the default and not one that the user named, the entry also says that no extra cost was agreed. The director then sees what the lever costs and why it was left out. Had she named a limit herself, the price alone would accompany the reason.